The final result ends a call in async tools on the Claude Messages API, the feature for answering a slow tool call as `"running"` and delivering its outcome later. Sometimes a running result has already delivered the last of the output, leaving nothing new to report. The final result should still have short `content`:

```json
{
  "type": "tool_result",
  "tool_use_id": "toolu_01",
  "content": "Job 12 has finished."
}
```

A `completed` result without `content` is accepted by the API, but Claude might respond by calling `wait`, the tool it uses to pause until a result arrives, expecting more output.